**Any concrete examples of what Claude Design's creator has made with it, beyond the signup animation?**

Nate Parrott, the Anthropic product designer who built Claude Design, gave three more in July 2026. One was a subway-times app with adjustable animation controls for dialing in the physics of the motion. Another was a set of Instagram-style color controls: he asked Claude for sliders and presets to tweak an app's color scheme, so he wouldn't have to describe colors in words. The third was a redesign of the Claude Design editor, which he and two teammates, Helen and Andrew, were riffing on inside the tool. He said they wouldn't ship it as-is, but it was how they explored what the product could become.